**Q: For a self-hosted managed-agents environment in TypeScript, I'm expecting to write my own polling and lease heartbeats around the SDK. Is that the deal?**

It isn't necessary. The Anthropic TypeScript SDK's `client.beta.environments.work.worker(...)` composes the whole worker loop for a self-hosted environment, the work queue your infrastructure claims sessions from. The loop runs like this:

1. Poll for work.
2. Set up the workdir and download the session agent's skills.
3. Run the tools, heartbeating the work-item lease as they run.
4. Force-stop on exit.
5. Loop back to polling.

Anthropic's claude-quickstarts Vercel sandbox demo uses this worker, calling its per-item form inside each Vercel Sandbox.